**Questions and answers: oversight and data handling at Doppel**

Doppel is a social engineering defense platform that uses Claude in a self-healing loop, a process that diagnoses missed email detections and proposes fixes. These answers follow Anthropic's case study of the company.

*Does a person look at every change that Claude proposes?*
No. A validator, which is a separate Claude check on whether a change generalizes, and Doppel's evals, the tests that score detection, screen out most proposals first. Only the best candidate from each run is put in front of a human.

*Do fixes ship without human approval?*
They did not at the time of the case study, when a person still reviewed, validated and deployed each fix.

*Are takedown requests filed by hand?*
Many are not. Nearly all paid-ad takedown requests go out automatically, as do a little over half of domain and social media requests.

*What happens to a real email before it is used for testing or training?*
A redaction step strips out the recipient and other personal details before the case joins an eval or training set. Emails involving sensitive categories, such as health information or anything about children, are dropped.

*May AI providers train on customer data?*
No. The prohibition appears in two places: Doppel's customer agreement bars any third-party AI provider from doing so, and Doppel's agreements with those providers prohibit it too.

*Which certifications does Doppel hold?*
It holds SOC 2 Type II and ISO 27001, 27701 and 42001.